**Python gets a `with` block for the Claude browser toolset. What's the TypeScript pattern for running a driver and cleaning up afterward?**

Use `try`/`finally`. Construct your driver, a subclass of the Anthropic TypeScript SDK's beta `BetaAbstractBrowserToolset20260801` called `MyBrowser` here, with your automation `backend` and `{ urlPolicy }`. Pass it in `tools` to `client.beta.messages.toolRunner`, which runs the agentic loop. Iterate with `for await`, read each message through `await stream.finalMessage()`, and call `await browser.close()` in `finally`. The `runToolsEagerly: true` option lets a call start before the response ends.

```typescript
const client = new Anthropic();
const browser = new MyBrowser(backend, { urlPolicy });
try {
  const runner = client.beta.messages.toolRunner({
    model: "claude-opus-5-6",
    max_tokens: 1024,
    tools: [browser],
    messages: [{ role: "user", content: "Visit example.com and summarize it." }],
    stream: true,
    runToolsEagerly: true
  });
  for await (const stream of runner) {
    console.log(await stream.finalMessage());
  }
} finally {
  await browser.close();
}
```